**Q: srt Windows token: which restricting SIDs, and what stays writable?**

Anthropic Sandbox Runtime (srt), whose Windows support is in alpha, runs each sandboxed process under a write-restricted token. Its restricting SIDs (security identifiers) are the sandbox account, `Everyone`, `RESTRICTED`, and one identifier for each `allowWrite` root of the session, meaning each path listed in `filesystem.allowWrite`.

Three kinds of location remain writable: the session's own `allowWrite` roots, the profile of the sandbox account, and anything writable by `Everyone`. Write rights held by groups such as `Users` or `Authenticated Users` do not apply. The token has no effect on reads.